**Availability** is the heading on a Claude feature's documentation page that names every offering supporting that feature. It shows whether the feature works on Claude Models on Google Cloud (Anthropic managed) or Claude Models on Google Cloud (Google managed). The Features overview is the place to find a given feature's page.